**What happens to mounted memory stores when a self-hosted Managed Agents session ends, versus when the worker is cancelled or killed?**

The `EnvironmentWorker` (the Python, TypeScript or Go SDK worker that runs tools on your host) has three distinct outcomes:

- **Normal session end:** it performs a final sync, spends up to 30 s flushing pending uploads, and removes the store directories under `/mnt/memory/`.
- **Cancelled mid-session:** it skips the final sync, but it still uploads the files that changed and still removes the directories.
- **Killed:** no teardown runs at all, so nothing more is uploaded, the directories stay behind, and unsynced edits in them are lost.

Cancellation is therefore the way to stop a worker early if you want the agent's memory edits to reach Anthropic.